**Q: I installed the CLAUDE.md Management Plugin from Anthropic's claude-plugins-official repo. It's just one slash command, right?**

No, the CLAUDE.md Management Plugin contains two complementary tools, and only one of them is a slash command. The other is a skill, which you call on with a plain-language request.

- **`claude-md-improver` (skill):** keeps CLAUDE.md aligned with the codebase. It is triggered by codebase changes and suits periodic maintenance.
- **`/revise-claude-md` (command):** captures session learnings. Its trigger is the end of a session, and it is used when that session revealed missing context.

The two serve different purposes. The skill checks CLAUDE.md files against the current state of the code, and the command records what came up during the current session.